**Our services are in Python, Ruby and Java. We want to group new Claude Managed Agents threads by workflow run. What does "no run" look like in each?**

Read `workflow_run_id` on `session.thread_created`, the event that Claude Managed Agents (beta) emits when a multiagent thread is created. For a workflow run's thread it holds the run's ID, which makes a usable grouping key. For any other thread it is `null`, represented per language:

| Language | Field | Value without a run |
| --- | --- | --- |
| Python | `workflow_run_id` | `None` |
| Ruby | `workflow_run_id` | `nil` |
| Java | `workflowRunId` | `Optional.empty()` |
| Go | `WorkflowRunID` | `""` |

PHP names the field `workflowRunID`, and C# uses `WorkflowRunID`.